# Design note: OAuth plus a routing header for a Claude custom connector

**Context.** An organization on a Claude Enterprise plan adds its remote MCP (Model Context Protocol) server as a custom connector. Each person must use their own account on the server, and a gateway in front of it needs its own routing header.

**Rejected: a header credential alone.** Request headers fit services that take one fixed credential, such as an internal tool or a service account. On Team and Enterprise plans, the whole organization uses that single credential. Individual sign-in calls for OAuth.

**Chosen: OAuth with a request header added.** Claude allows both on one connector and sends the headers on every request alongside the OAuth bearer token. The combination serves three purposes: verifying where a request came from, passing additional client metadata, and working with tunnels and gateways that need a routing header. It also works when OAuth uses your own pre-registered client credentials.

**OAuth client.** This server supports Client ID Metadata Documents, so the design uses the recommended **Claude's OAuth client (CIMD)**, shown as **Use Claude's published identity** in some forms of the dialog. The server reads Claude's client details from a document that Anthropic hosts, and nothing has to be set up.

**Constraints.**

- `Authorization` can't be configured as a request header on an OAuth connection, because OAuth uses that header. The gateway must read a different one.
- Claude stores each header value securely and doesn't show it again after saving.
- A name entered through **Custom header** needs Anthropic's review and approval; Claude rejects the save for an unapproved name.

Request headers are available on Free, Pro, Max, Ultra, Team and Enterprise plans.